Five things are verified before Claude uploads an oncall chart. The headline numbers are each worked out again. Coloured intervals or gaps and stated problems must map to each other in both directions. The breakdown has to sum, a single timezone has to run throughout, and the picture has to entail the takeaway in the caption. Claude does this from the raw rows, leaving the chart itself aside. In `references/charts.md` of the claude-tag-oncall plugin for @Claude Tag, the pass is called adversarial re-derivation.